Some Claude Cowork tasks run in the cloud, in a virtual machine hosted by Anthropic on its servers, and an admin has no way to install an endpoint detection and response (EDR) sensor there. A sensor can be placed only in the virtual machine that runs on the user's own computer. That local scope is the limit of the EDR sensor integration for Cowork on Claude Desktop, which is in beta for Team and Enterprise plans.